# List User Activity: one row per member, per day

The Claude API's List User Activity endpoint, `GET /v1/organizations/analytics/users`, reports what each user in an organization did on a given day. The response holds activity metrics for every user, sorted by email address, and arrives in pages linked by a cursor.

Two conditions gate access. The organization must be on a Claude Enterprise plan, and the API key that makes the request must have the `read:analytics` scope.

## Choosing the day

The optional `date` query parameter picks the day to report. It is a UTC date written as YYYY-MM-DD, and it cannot be earlier than 2026-01-01. A separate parameter, `starting_date`, requests a date range instead. A request uses one of the two and never both.

```
GET /v1/organizations/analytics/users?date=2026-03-10
```

Recent data has two caveats. It typically becomes available with a 1-day lag, which varies by query, and a request for a date that is too recent fails with an error that names the latest available day. Published figures may also be revised by a few percent over the following days, so two reads of the same recent day can differ slightly.

## Reading every page

`limit` sets how many results a page holds, from 1 to 1000, with 100 as the default. To continue, take the `next_page` field of a response and send its value as the `page` parameter of the next request:

```
GET /v1/organizations/analytics/users?date=2026-03-10&page={next_page}
```

The cursor is opaque, so a client passes it back exactly as received.